Planning a kitchen renovation with Claude produces pages of talk about tiles and cabinet depths, most of it settled. The developer of the planning app would like to replace the early turns with a few paragraphs of decisions.

The app uses message threads, the Messages API beta (header `message-threads-2026-08-12`) that keeps a conversation on the server. A thread is append-only, so its earlier turns can't be replaced. Setting the `compaction` parameter on a request with `thread` doesn't help either; it returns a 400.

Compact by starting over from a summary. Write the summary in your own code, then send it as an ordinary message in a new create request, with `system` and `tools` included again:

```json
"thread": {"type": "create"}
```

The API stores this shorter conversation, including Claude's reply, under the new response `id`. Use that `id` as `previous_message_id` in the next continue request.